"See what Claude learned about you" is a button you can click after importing memory from another AI provider into Claude. It starts a new conversation using the prompt "I updated my memory. What did you learn about me?" The updated memory itself appears shortly after the import is complete. Since memory imports are experimental, Claude may not have incorporated everything you pasted.